Rahul writes tooling for a software consultancy. An old helper module of his does three things against one Claude Platform queue with raw HTTP calls: it shows the entries, opens one, and posts an answer to it. He is replacing the raw calls with library methods.

The entries are compliance review cases, which the Anthropic Python SDK exposes in beta at `client.beta.compliance.review.cases`. `list(**params)` calls GET /v1/compliance/review/cases and returns a `SyncPageCursor[BetaComplianceReviewCase]`. `retrieve(case_id)` opens a single case through GET /v1/compliance/review/cases/{case_id}. The answer goes through `respond(case_id, **params)`, which calls POST /v1/compliance/review/cases/{case_id}/respond.

```python
# client: Anthropic Python SDK client
cases = client.beta.compliance.review.cases
page = cases.list(**list_params)
case = cases.retrieve(case_id)
case = cases.respond(case_id, **respond_params)
```

Both `retrieve` and `respond` return a `BetaComplianceReviewCase`, so Rahul handles their results with the same code.